**Q: I need to create a record in Salesforce and use its result in a second request, all in one call. Is `/composite/batch` the endpoint for that?**

No, that job needs `POST /composite`. Both Salesforce REST endpoints accept up to 25 subrequests, but the salesforce-api skill in Anthropic's claude-tag-plugins repository draws a clear line between them. `POST /composite` supports cross-references: a later subrequest refers to a prior result with `@{RefId.fieldPath}`. Its body has this shape, with `?` marking optional keys:

```
{allOrNone?, collateSubrequests?, compositeRequest:[{method, url, referenceId, body?, httpHeaders?}]}
```

`POST /composite/batch` runs independent subrequests, with no cross-references and no transaction, so one subrequest cannot use another's output. Its body is:

```
{batchRequests:[{method, url, richInput?}], haltOnError?}
```